**Q: To repeat my benchmark in Claude, can I just send the prompt again in the same conversation?**

Use a separate new chat for each run. The "Run it twice" exercise in AI Fluency for Scientists (beta) on Claude Academy sets it up this way:

1. Start a new chat, so that nothing you said earlier affects the result. If memory is on, turn it off for this chat only before sending your first message, then run the benchmark.
2. Start a second new chat, so that Claude can't reread its first answers. Again turn memory off for that chat only, if it's on, before the first message.
3. Send the same prompt in the second chat.

The Help Center explains how to turn memory off.